**Self-check: true or false about the Claude Compliance API**

**1. Leaving out `anthropic-version` always produces an error.**
False. With that header missing, some Compliance API endpoints answer with a 400 `invalid_request_error`, while the rest go ahead and treat the request as version `2023-06-01`. Code behaves the same everywhere only when it always sends the header.

**2. The audit log export is one of the Compliance API's endpoints.**
False. It is a separate claude.ai feature, located under **Organization settings** on the **Data and privacy** page, where owners and primary owners download organization events as a CSV.

**3. The Compliance API is the tool for denying a prompt before the model processes it.**
False. That job belongs to inference hooks, which deliver each governed prompt to the organization's AI security server before inference so that it can be denied in real time. The Compliance API looks backward at records, and what it returns is richer: organization settings and full non-text files are examples.

**4. A SIEM can receive Security posture changes through the Compliance API.**
True. Changes on the Security posture page can be delivered this way to a SIEM (security information and event management system) and to other security tools.

**5. Aggregated cost figures come from a different API family.**
True. The Claude Enterprise Analytics API and the Claude Code Analytics API supply aggregated usage and cost numbers to IT, FinOps, and platform teams. Security, legal, and compliance teams get per-event records from the Compliance API.